**Order of operations: a Console Admin API key that reads the Activity Feed**

The Activity Feed is the part of the Compliance API that reports organization-wide activity events. In a Claude Console organization, a Console Admin API key can read it and a token with the `org:admin` scope cannot. Timing decides whether the key works, so follow this sequence.

1. **Confirm that you have an organization.** An individual Console account has no way to create an Admin API key.
2. **Confirm your role.** You must hold the admin role in the Claude Console organization.
3. **Enable the Compliance API now, before any key exists for this job.** A key that predates the enablement can't read the feed. The remedy for such a key is to replace it with a new one.
4. **Check whether the Safety Cases API is available to your organization.** If it is available at creation time, the new key can also read and respond to the organization's Safety Cases. There is no option to omit that access, so keep the list of people who create and hold keys short.
5. **Create the key.** Sign in to the Claude Console and visit `platform.claude.com/keys/admin-keys`. Click **Create admin key**, supply a name, select a key expiration, and click **Add**.
6. **Save the secret before leaving the page.** The value starts with `sk-ant-admin01-` and appears in full a single time. Copy it into your secrets manager.